**What a vault does, and how `vault_ids` puts it to use**

Vaults hand the management of credentials over to Anthropic. In Claude Managed Agents (beta), a developer stores secrets in a vault, such as MCP credentials or `environment_variable` credentials, and Anthropic manages them on the developer's behalf. Attachment to a session is controlled by `vault_ids`: when the vault's ID is listed there, the session gets that vault.

```json
{"vault_ids": ["<vault_id>"]}
```